Five operations are available for working with a session's resources in the Claude API beta: adding one, listing them, getting one, updating one and deleting one. Adding and listing use the collection path, while the other three append a resource ID to it.

```
POST   /v1/sessions/{session_id}/resources
GET    /v1/sessions/{session_id}/resources
GET    /v1/sessions/{session_id}/resources/{resource_id}
POST   /v1/sessions/{session_id}/resources/{resource_id}
DELETE /v1/sessions/{session_id}/resources/{resource_id}
```

Together, these five endpoints make up the beta Sessions Resources API.